Engineering, a plugin in the Claude plugin marketplace, lists code review among its uses. The listing illustrates this with the prompt "Review this pull request and flag potential issues with error handling and performance". A pull request is a proposed set of code changes submitted for review, and the example directs attention to two concerns in it: how errors are handled and how the code performs.